An admin tracing a change to the organization's Claude Design setting, or to its chat setting, can find it in the Claude Compliance API feed at `GET /v1/compliance/activities`. Both changes are reported with boolean or null values for before and after, inside the `updates` array of a `ClaudeOrganizationSettingsUpdated` activity. Claude Design goes by the type `claude_ai_design_enabled`, and chat goes by `chat_enabled`. A Claude Design entry has this shape:

```json
{
  "type": "claude_ai_design_enabled",
  "current_value": false,
  "previous_value": true
}
```